A new HR-sync service at a brewery needs a credential to manage the team's claude.ai organization, and the primary owner has been searching the Claude Console at `platform.claude.com` for it. That is the wrong site. An organization managed in claude.ai is a Claude Enterprise organization, and its credential, the Enterprise Admin API key, is created there.

The owner lists every scope the service needs, since none can be added later, and then follows these steps:

1. Sign in to claude.ai.
2. Open **API** under **Organization settings**, at https://claude.ai/admin-settings/api-access.
3. Find the **Keys** section and click **Create key**.
4. Name the key and select its scopes.
5. Click **Create**.

A key with the `delete:compliance_user_data` scope also needs **Confirm and create key**. The secret appears only once, so the owner stores it in a secrets manager. A key made this way is for the brewery's organization only.